**`CLAUDE_CODE_WORKFLOW_PREFIX_STAGGER_MS` in Claude Code**

`CLAUDE_CODE_WORKFLOW_PREFIX_STAGGER_MS` is an environment variable tied to a Claude Code 2.1.229 improvement in workflow fan-outs, where a workflow launches several sibling agents. That release staggered siblings sharing the same prompt prefix, so that later agents read the cached prefix rather than paying for it again. Setting the variable to zero disables the staggering:

```
CLAUDE_CODE_WORKFLOW_PREFIX_STAGGER_MS=0
```